**Worked example: three keys in one Claude Console organization**

Consider a hypothetical team with an API account that has three keys in the Claude Console. The example applies the behavior Anthropic describes in its changelog for personal keys, service account keys and workspace API keys.

**Key A is a personal key.** A developer named Priya creates it for a prototype. A personal key acts as the user who created it, so Key A acts as Priya and has the same permissions she has. The prototype lives in a single workspace, and Priya scopes the key to that one workspace.

**Key B is a service account key.** The team uses it for a nightly script. This kind of key acts as a service account and carries the same permissions as that service account. The script has to call admin endpoints and touch several workspaces, so the team picks the wider option, in which a key works on admin endpoints and across every workspace the account can reach. The two scoping choices are open to both kinds: Priya's personal key could have taken the wider option, and Key B could have been limited to one workspace.

**Key C is a workspace API key.** The team still has it in use. Workspace API keys remain supported as a legacy option, so Key C can exist next to Keys A and B.

An admin then reviews usage. Keys A and B each act as a specific account, which lets admins track usage per account: Key A's usage belongs to Priya and Key B's belongs to the service account.